**What self-hosted runners report about their host**

Self-hosted runners for Claude Code began reporting certain host configuration to Anthropic's service in version 2.1.337, released December 4, 2026. A runner told the service when its host asked for another model provider, when the host defaulted to plan mode or accept edits mode, and when the host banned auto mode in managed settings.